An AWS account linked to Anthropic earlier might later gain Claude Platform on AWS, or a linked Google Cloud project might gain Claude Models on Google Cloud (Anthropic managed). The new Claude Platform organization then needs linking to yours, which you can't undo yourself, so check for reasons to wait as you would before a first link. Next, open the account on the Verification Portal's **Linked accounts** page and click **Refresh**, which also verifies it again. The button is limited to AWS accounts and Google Cloud projects linked through "Link a cloud account".